**I'm building an inventory of our plugin marketplaces with the Claude API. I've been assuming the list call returns only the ones our organization owns, so I'd miss whatever individual members set up for themselves. Is that right?**

No, the list covers both kinds. List Plugin Marketplaces, one of the beta organization endpoints in the Claude API, returns the marketplaces that Plugins live in, and that includes the organization's own marketplaces as well as its members' personal ones.

```
GET /v1/organizations/plugin_marketplaces
```

Results are ordered newest first, so a recently created marketplace comes before an older one. An inventory built from this call should expect personal marketplaces to appear alongside the ones that the organization owns.